An IT trainer preparing an onboarding session expects one question from new users of the Claude desktop app: why does it offer several ways of working, and are these different AIs?

The app offers three ways to work with Claude: Chat, Claude Cowork and Claude Code. Anthropic's guide to deploying Claude across an organization answers the second part directly: "The three share the same Claude underneath; what changes is the workspace around it."

The trainer can therefore explain the choice by task. Chat is fast and conversational with no setup, suited to a question, a rewrite or a quick brainstorm. Claude Cowork offers folder access, connectors, skills and scheduled runs for research, analysis and finished documents. Claude Code offers codebase access, diffs, git and development environments for writing, testing or shipping software. The guide counts teaching people when to reach for each as part of deploying Cowork well.